**What must come first: ordering rules in the Claude Enterprise MCP tunnel check**

Parts of the certificate and token check for an MCP tunnel in Claude Enterprise have a fixed order. This note collects those rules for the Owner (Owner or Primary Owner) and the engineer who runs the tunnel stack.

**The account precedes the tunnels.** When an Owner's account could be compromised, it is secured before anything else in the check. Only afterward does the team examine each active tunnel.

**New connect tokens precede CA recovery.** The check can reveal that your own certificate authority (CA) was revoked while every certificate and token on the tunnel is accounted for. Calls fail until that CA is replaced, so the repair feels urgent. Even so, if a connect token leaked, new connect tokens are deployed first. The Owner then asks the engineer to follow the "If the CA was revoked" steps.

**The list precedes any revocation.** Revoking a CA has an immediate effect: any install that still uses it starts failing requests right away. The failures last until an Owner adds the CA again or it is replaced. That is the risk to weigh when the Owner compares **Certificates** with the engineer's list of CAs in use.

**Key exposure precedes any thought of undoing.** Adding a revoked CA back can end the failures, but never do it if the CA's key could be exposed. In that case, replacing the CA is the remaining way to end them.